**Worked example: adding a second MCP server to a running tunnel**

An organization uses MCP Tunnels (private beta) to let Claude reach one internal MCP server at `docs.abcd1234.tunnel.anthropic.com`. It now wants a search server as well. The MCP Gateway, the Anthropic-provided component that routes requests by subdomain, needs one new route in its config:

```yaml
tunnel_domain: abcd1234.tunnel.anthropic.com
routes:
  docs: http://docs-mcp.internal:8080
  search: http://search-mcp.internal:8080
upstream:
  allowed_ips:
    - 10.0.0.0/8
```

This deployment uses Docker Compose, so the operator applies the change with a restart. A Kubernetes deployment would use `helm upgrade` instead.

```shell
docker compose restart mcp-gateway
```

Certificates stay as they are, because the wildcard certificate covers all subdomains. The configuration of cloudflared, Cloudflare's tunnel agent, also needs no change.

Next, an organization admin signs in to claude.ai, goes to Organization Settings → Connectors → Add → Custom → Web and enters `search.abcd1234.tunnel.anthropic.com`. The prefix `search` is the route key. Users who want the server open Settings → Connectors and click Connect next to it.

The gateway logs then show "IP validation failed", which means that the upstream resolved to an IP outside `allowed_ips`. The operator checks the address:

```shell
dig +short search-mcp.internal
```

Suppose that it returns `172.16.4.12`, which `10.0.0.0/8` does not contain. After confirming that this address really belongs to the search server, the operator adds a range that includes it:

```yaml
upstream:
  allowed_ips:
    - 10.0.0.0/8
    - 172.16.4.0/24
```